**The SDK's description mentions browser environments, so I figured I could move my Claude calls from the server into client-side code unchanged. Anything I'm missing?**

You're missing the default. Web browsers appear among the runtimes of the Anthropic TypeScript SDK (`@anthropic-ai/sdk`), but browser support is disabled by default. Code that works on Node.js won't simply run in a web page out of the box.

The reason is credential safety: running the client in a browser could expose your API credentials, and the off-by-default setting exists to avoid that. Your current server-side setup doesn't hit this restriction, as long as it uses a supported runtime such as Node.js 20 LTS or a later non-EOL version.